Google Docs, Slides and Sheets can be translated by Claude from a conversation by way of a Google Drive integration. The tools tied to that integration include `get_google_drive_translation_status` and `get_google_drive_context`. Both appear in the tool list of the General Translation connector, which links Claude to projects on General Translation, an AI localization platform for software teams.